A teaching assistant preparing a workshop has cloned Anthropic's claude-cookbooks repository and wants to build the research-agent image. The Dockerfile sits in `claude_agent_sdk/hosting/`, so he assumes he should build from that folder. The right place is one level up. The Docker build context, the directory whose files the build can use, is the parent directory `claude_agent_sdk/` and not `hosting/`, because the image needs `research_agent/` and `utils/` alongside `hosting/`. He runs:

```bash
cd claude_agent_sdk/
docker build -f hosting/Dockerfile -t research-agent .
```

The `-f hosting/Dockerfile` option points to the Dockerfile inside `hosting/`, `-t research-agent` names the image, and the final `.` makes `claude_agent_sdk/` the build context.